A `429` error on a Claude request sent with `speed: "fast"` can mean that a limit distinct from the standard rate limits has been exceeded. In that case the `retry-after` header in the response tells the caller when capacity is available again. Google Cloud handles rate limits and quotas for Claude Models on Google Cloud (Google managed). The separate limit behind this error is the dedicated fast mode rate limit.